**What happens to sessions when Code is turned off**

Code sessions and their conversations remain on users' devices after an administrator turns off Code, the embedded Claude Code interface in Claude Desktop on third-party (3P). Setting `isClaudeCodeForDesktopEnabled` to `false` stops users from opening Code, but it isn't a way to erase what is stored. To have the app delete sessions once they have gone a period without activity, even with Code off, set `codeSessionRetentionDays`.